To verify a self-hosted Claude Managed Agents backup on Docker Compose, there is no need to stop the stack or fill in database names. The container supplies `$POSTGRES_USER` and `$POSTGRES_DB`, so those stay as written, while the paths of the backup and its key are yours to substitute. From the stack's Compose directory, `psql` recreates a `_restored` database, `age` decrypts the dump, and `pg_restore` loads it:

```bash
docker compose exec -T postgres sh -c 'psql -U "$POSTGRES_USER" -d postgres \
    -c "DROP DATABASE IF EXISTS ${POSTGRES_DB}_restored" -c "CREATE DATABASE ${POSTGRES_DB}_restored"' \
  && age -d -i cma-backup.agekey cma_server-<old-version>.dump.age \
 | docker compose exec -T postgres sh -c 'pg_restore -U "$POSTGRES_USER" -d "${POSTGRES_DB}_restored" --no-owner --exit-on-error'
```